`@beta_tool` is the decorator in the Anthropic Python SDK that defines a tool for the tool runner, the beta helper that automates Claude's tool-use loop. It is applied to a function with type hints and a docstring, and it inspects the function arguments and docstring to derive the tool's JSON schema. The `Args:` part of the docstring describes each parameter.

```python
from anthropic import Anthropic, beta_tool

@beta_tool
def calculate_sum(a: int, b: int) -> str:
    """Add two numbers together.

    Args:
        a: First number
        b: Second number
    """
    return str(a + b)
```